Alter Domus can take on new mandates because, with its Claude-powered document engine, document volume no longer translates directly into manual review, according to Anthropic's case study. Where document review sits on the path to onboarding, faster processing also helps new funds go live sooner. The case study adds that answers from DomusAI, the fund administrator's internal AI assistant, are more consistent across teams and jurisdictions because everyone draws on the same knowledge.